Another sandbox is the probable reason when macOS will not let Claude Code start its own sandbox. Beginning with version 2.1.333, released on November 30, 2026, Claude Code's error pointed to that cause directly. The refusal that received the clearer explanation is the one reported with this text:

```
sandbox_apply: Operation not permitted
```